How long does each file type last in an Enterprise Frontier Safeguards (EFS) S3 bucket for Claude? Transcripts last 28 days by default, followed by 3 days as a noncurrent version. That period is `transcripts_expiry_days`, which accepts 1 to 28 and should keep its default unless Anthropic supplies a different number. Cases, notices and your responses are timed from their last write or replacement by `review_expiry_days`, and they spend an equal period as noncurrent versions unless you delete every version. A review summary gets the shorter of the two Terraform values, plus no more than 3 noncurrent days.